A high school math coach wants worked solutions to last year's contest problems for her training camp, but she has been burned by confident proofs that fell apart when a student read them closely. The math-olympiad skill (version 0.1.0), part of the math-olympiad plugin in Anthropic's GitHub repository anthropics/claude-plugins-official, is built for this. It solves IMO, Putnam, USAMO and AIME problems by pure reasoning, without tools. A verifier agent with a fresh context then attacks the proof using specific failure patterns rather than a generic "check logic". The output carries calibrated confidence, so she gets "no confident solution" instead of a bluff. If LaTeX is available, the skill produces a clean PDF once verification passes. She installs it with:

```
/plugin install math-olympiad@claude-plugins-official
```